The Nakama, Shahboz Ibragimov's agent fleet on Claude Managed Agents, follows a written rulebook that defines each agent's lane. Items such as pricing questions, sensitive accounts and ambiguous asks route to Ibragimov, a business development representative at Anthropic Japan. Three agents draft emails: Henji (replies), Sabaki (first-touch emails to leads) and Nokori (meeting follow-ups). Every draft arrives with a short summary at the top, so he reads the summary, confirms, makes revisions and sends without tracing the whole thread.